**Cleanup and buffer conversion in a C++/CLI wrapper**

A C++/CLI wrapper that exposes a native library such as the Zoom Video SDK to .NET has to clean up after itself and convert arrays and buffers. For the conversion, the Zoom plugin's `video-sdk/windows` skill pairs `pin_ptr` with `Marshal::Copy`. For IDisposable cleanup, the skill calls for both a finalizer and a destructor, which are written like this:

```cpp
!Class()   // finalizer
~Class()   // destructor
```